**What a deprovisioned developer sees on a Claude apps gateway**

After an organization deprovisions someone in its identity provider, a failed session refresh makes Claude Code ask that developer to log in again. In normal use these refreshes go unnoticed, because a session on the self-hosted Claude apps gateway renews silently ahead of its expiry. The expiry is the session lifetime, which the operator sets in the `session` block of `gateway.yaml` with the `ttl_hours` key, for example `ttl_hours: 1`.